A stargazing app's developer is about to write an allowlist of "models that work with our client," fearing that only some Claude models answer an OpenAI Python SDK call. She wants to compare sky-tour narration across several of them.

The allowlist is unnecessary. OpenAI SDK compatibility, Anthropic's layer for evaluating Claude with an official OpenAI SDK, is available on every model. On the Claude API it is listed under the Messages API with the status Available for all models. She sets the base URL to `https://api.anthropic.com/v1/`, supplies a Developer API key, and varies `model`, for example among `claude-fable-5-2`, `claude-opus-5-6` and `claude-sonnet-4-6`.

Some parameters still differ by model. On Claude 4.7 and later models and Claude Mythos Preview, a `temperature` below 1 returns a 400 error, so she omits it. The layer is not considered a long-term or production-ready solution for most use cases.